# Scoping a TypeScript browser-and-desktop agent: where the work is

Before estimating an agent on the beta browser and computer toolsets in Anthropic's TypeScript SDK, separate the small part from the large part.

**The small part is the loop.** Once `browser` and `desktop` exist as toolset instances, and `client` and `messages` are set up, the SDK's tool runner needs only this for Claude Opus 5.6:

```typescript
try {
  const runner = client.beta.messages.toolRunner({
    model: "claude-opus-5-6",
    max_tokens: 1024,
    tools: [browser, desktop],
    messages,
    stream: true,
    runToolsEagerly: true // so a call can start before the response ends
  });
  for await (const stream of runner) {
    console.log(await stream.finalMessage());
  }
} finally {
  await Promise.all([browser.close(), desktop.close()]);
}
```

The `finally` block closes both instances when the run ends.

**The large part is what the SDK leaves out.** Budget time for these items:

1. *Environment and driver.* No browser, desktop, or ready-made driver is included. A driver operates the browser or desktop, and you either adopt one from a partner integration or implement it.
2. *URL policy.* None ships with the SDK. Write one and pass it to the browser class as `urlPolicy` (`url_policy` in Python). It runs before each `navigate` to a URL.
3. *Request interception.* The policy sees `navigate` calls only. Redirects, links Claude clicks, and requests a page makes go around it, so the driver has to intercept them.
4. *File handling.* The browser-only `filePolicy` (`file_policy`) sets upload roots and download path exposure.
5. *Enabled members and entry fields.* On both classes, `configs` selects which members, meaning individual tools, are enabled. `toolConfigs` (`tool_configs`) is separate and sets fields such as `cache_control` on the `tools` entry.